**Q: Fastest fix for "Agent would be spawned with zero tools" in Claude Code?**

The error means nothing in the subagent's `tools` list matched a usable tool, and it names the entries that failed. You have three general fixes:

1. Compare each named entry with the tools available to subagents and correct it, for example changing `Grpe` to `Grep`.
2. Take out entries for tools the session doesn't have, such as MCP tools from a server that isn't connected.
3. Delete the `tools` field from the definition, which gives the subagent every tool available to subagents.

For the third option, remove the field itself. A `tools` list left empty also avoids the refusal, but Claude Code then launches the subagent without tools.